Claude Mythos models support programmatic tool calling, the feature that lets Claude call your tools from code in a code execution container, on some platforms only. Claude Mythos 5.2, Mythos 5.1 and Mythos 5 are supported through the Messages API on the Claude API, Claude Models on Google Cloud (Anthropic managed), and Microsoft Foundry (hosted on Anthropic). Claude Platform on AWS lists no Mythos model for the feature.